RFQs that are allowed to go quiet join the unbid book, a metric that the RFQ-to-quote chain in Claude for Manufacturing counts as its own. Customer silence therefore never triggers a cancellation, a decline, a closure or a no-bid. What changes is only how visible the inquiry is to the estimator; its status stays where it was. The rfq-to-quote skill names this state "stale" and describes it as "a visibility change, never a status change."